**Cleaning up after a migration**

With his publishing group's move to Microsoft Entra finished, Oleksandr wants the old Okta connection gone from the Claude parent organization. A few freelancers were never added to Entra, and he wonders what happens to them.

Deleting an identity provider (a single sign-on, or SSO, application with its directory sync) removes its domain routing and group-to-role mappings and disconnects its directory, the users and groups it syncs through SCIM. Users who were members only through that directory are removed at the next sync of a remaining directory. That covers the freelancers, so he should add them to Entra first.

Had Okta been the parent organization's only identity provider, he couldn't delete it, though he could turn off its SSO or directory sync instead. Multiple identity providers are in beta for parent organizations enrolled in centralized management, on Enterprise plans and Claude Platform.